# How to read an attestation object in Security posture results

An attestation is a person's recorded statement about a security control, such as Completed or Accepted risk. The Compliance API from Anthropic returns it in the `attestation` field of a control when you call `GET /v1/compliance/organizations/{organization_id}/security_posture`. A shown attestation has this shape:

```json
{
  "state": "in_force",
  "attested_at": "2026-10-20T15:04:00.220114Z",
  "comment": null,
  "attested_by": {
    "type": "user_actor",
    "user_id": "user_01WxYzAbCdEfGhJkMnPqRsTu"
  }
}
```

1. **Check `state` first.** The attestation is in effect when `state` is `in_force` or `null`. The two mean the same, and `null` turns up only on manual controls. Treat a value that you do not recognize as not in effect.

2. **Read `attested_at` as the time the attestation was made.** It is an RFC 3339 time in UTC.

3. **Do not look for an expiry field.** The response includes no end date, so `state` settles the question. An attestation stops being in effect at 00:00 UTC on its end date, and an end date that was saved can be found as `review_date` on the attestation activity.

4. **Interpret `comment` together with `comments_status`.** A comment holds at most 2,000 characters. It is `null` when no comment was saved, and also whenever the top-level `comments_status` field is anything other than `available`.

5. **Handle a missing attester.** When present, `attested_by` has a `type` that is always `user_actor` and a `user_id` that begins with `user_`. The whole object is `null` in three cases: your key holds neither `read:compliance_user_data` nor `read:org_audit`, the person's account has been deleted or is being deleted, or the endpoint does not return who attested for that organization.